**Q: I'm new to all this. I keep seeing the name Claude Science, but what actually is it?**

Claude Science is Anthropic's workbench for rigorous scientific research. Anthropic describes three things it does: it runs analyses, it searches databases, and it traces steps from data wrangling through to publication. The stated aim is to leave researchers more time for the science itself. Access to Claude Science comes with both seat types on the Claude Team plan for scientists, Anthropic's discounted plan for academic and nonprofit research groups, where it sits alongside Claude Code and Cowork in the Standard seat and therefore in Premium as well.